A middle school principal notices that his staff meetings about AI mix two kinds of questions. One teacher asks whether AI should touch a task at all, while another asks how to get a better result from a chat she has already started.

The 4D Framework for AI Fluency, taught in Claude Academy's AI Fluency for K-12 Educators course, separates these by grouping its four competencies into two loops. The Delegation-Diligence loop guides higher-level decisions about when to use AI: dividing work between humans and AI (Delegation) and taking responsibility for that use (Diligence). The Description-Discernment loop guides effective day-to-day interactions: communicating with AI (Description) and critically evaluating its work (Discernment). The principal can route the first teacher's question to Delegation-Diligence and the second to Description-Discernment.